**`/unpause`: request and response on a self-hosted Claude Managed Agents server**

The `/unpause` route returns a paused agent to service. Neither the SDK nor the `ant` CLI has a pause method, so this is a plain HTTP `POST`:

```bash
curl "$ANTHROPIC_BASE_URL/v1/agents/agent_local_011CYm1BLqPXpQRk5khsSXrs/unpause" \
  -sS \
  --fail-with-body \
  -X POST \
  -H "x-api-key: $ANTHROPIC_API_KEY" \
  -H "anthropic-version: 2026-10-21" \
  -H "anthropic-beta: managed-agents-2026-04-01"
```

Here `x-api-key` carries the server API key. A single sign-on user replaces that header with `Authorization: Bearer $ANTHROPIC_AUTH_TOKEN`. The server answers with the agent, whose `status.type` is `active`. Keep the address at `$ANTHROPIC_BASE_URL`, since a request to `https://api.anthropic.com` hands your key or token to Anthropic.